An untested load case, a supplier that has not yet been qualified for the material, or a tolerance sitting close to demonstrated capability may leave a trade study's recommendation exactly as it was. Each still belongs in the memo as an open risk of the chosen design. Naming such unresolved items, whether or not they affect the pick, is what the trade-study-report skill of the Claude for Manufacturing plugin tells Claude to do.